The Benchling integration for Claude combines different types of Benchling data into one unified answer. Those types include experimental results and study data, notebook content, and structured records such as registry items, inventory, and templates. Scientists are saved from manually piecing information together across entries or projects, and the results follow the access permissions already set in Benchling.